Helen runs a pottery studio, and her personal number is on every flyer in town. Before connecting her Mac's texts to a Claude Code assistant, she asks what happens when a stranger messages her about class times.

In the iMessage plugin for Claude Code (anthropics/claude-plugins-official), the `dmPolicy` key in `~/.claude/channels/imessage/access.json` answers this. It governs texts from senders who are not listed in `allowFrom`, the list of permitted addresses.

```jsonc
"dmPolicy": "allowlist",
```

The default is `"allowlist"`, chosen because the plugin reads the user's personal `chat.db`, the Messages database. Under it, the stranger's text is dropped silently. The other values are `pairing`, which sends every contact who texts a pairing code and suits only a number that very few people have, and `disabled`. Whichever value Helen picks, texts she sends to herself bypass the policy and reach the assistant.